Anthropic's single-agent-loop-kit says a rule that moves from a subagent's prompt into a tool should be proved with a direct call. The developer calls the tool with a case that breaks the rule, checks that it refuses, and turns that check into a unit test. According to the kit, the eval cannot show this: a task that passes because the model never tried the forbidden action says nothing about what the tool would have done.